**The PreToolUse hook event in Claude Code**

Hooks are handlers that Claude Code runs automatically at set points in a session. PreToolUse occupies the gap between two moments: Claude has finished creating the parameters for a tool call, and the call has not yet been processed. A handler at this point can return one of four decisions, which are to allow, deny, ask or defer the call.

Matching is by tool name. The built-in names include the shell tools `Bash` and `PowerShell`, the file tools `Edit`, `Write`, `Read`, `Glob` and `Grep`, the web tools `WebFetch` and `WebSearch`, and `Agent`, `Workflow`, `AskUserQuestion` and `ExitPlanMode`. Any MCP tool name can be matched as well. `EndConversation` is the exception among tools, because PreToolUse never fires for it.

The event is tied to Claude calling a tool, and some shell commands run by another route. Injected commands are shell commands that pass a permission check and then run while a skill loads. A PreToolUse hook matching `Bash` doesn't see them. Logging or blocking them takes a hook on a separate event, PreSkillShellCommand.

Applications built on the Agent SDK can register a callback hook on `PreToolUse`. The timeout matters in that case: a callback that runs past its timeout blocks the tool call. A slow check in an Agent SDK callback therefore stops the tool from running, even though the callback never returned a deny decision.